**Q: What's the diff between the advisors allowed for Sonnet 5.6 and for Sonnet 5.5?**

One model: `claude-sonnet-5-5`. With the advisor tool (beta), where the executor is the top-level `model` and the advisor is named inside the `advisor_20260301` tool, Claude Sonnet 5.6 as executor accepts ten advisors. Nine of them are the same ones that Claude Opus 5.6 accepts:

- Claude Mythos 5.2, 5.1 and 5
- Claude Fable 5.2, 5.1 and 5
- Claude Opus 5.6, 5.5 and 5

The tenth is `claude-sonnet-5-6` itself. Claude Sonnet 5.5 as executor accepts all ten and adds `claude-sonnet-5-5`, which makes eleven. So Sonnet 5.6 can advise Sonnet 5.5, but Sonnet 5.5 advising Sonnet 5.6 is rejected with a `400 invalid_request_error`.